**Where are the response fields for `ant` commands described?**

*I'm writing a `--transform` filter and need to know the shape of what comes back. A colleague told me that some CLI resources have no reference coverage, so I'd have to guess from the output.*

Your colleague is mistaken. Every API resource that the `ant` CLI exposes is documented in the Claude API reference. It covers endpoint-specific parameters, request fields and response schemas, and a response schema gives you the field names for the GJSON path that `--transform` uses to filter or reshape a response. The entry for creating messages is at https://platform.claude.com/docs/en/api/cli/messages/create.

For a quick local check, `ant --help` lists the resources, and `--help` after a subcommand shows its flags and parameters.